**Formula injection defense: the threat it addresses**

The formula injection defense in the entity-compliance skill of Anthropic's claude-for-legal corporate-legal plugin tells Claude to neutralize formula injection before writing any cell in Excel, Sheets or CSV output. The skill treats counterparty-sourced text, meaning contract quotes, party names, registered agent data and CLM exports, as attacker-controlled. A cell that begins with `=`, `+`, `-`, `@` or certain whitespace characters, such as a tab or line break, will be interpreted as a formula or will break the row structure.